# Incident review: a Ruby summarizing script that stopped partway through

**What happened.** A developer signed in with `ant auth login` and started a long script built on the Anthropic Ruby SDK. The early requests to the Claude API succeeded. Later, every request failed with an authentication error, although the code had not changed.

**Cause.** The sign-in stores an access token, and that token expired during the run. The Anthropic Ruby SDK uses the stored token but never renews it.

**A false lead.** The developer first suspected the network. The SDK raises a subclass of `Anthropic::Errors::APIError` both for a 4xx or 5xx response and for a failure to reach the API, so the parent class alone did not separate the two cases. A network failure would have appeared as `Anthropic::Errors::APIConnectionError` or its subclass `APITimeoutError`, with the underlying exception available in `cause`.

**Recovery.** One shell command restored service:

```bash
ant auth print-credentials --access-token > /dev/null
```

This renews and saves the token when it has expired or has 2 minutes or less left. The `> /dev/null` part stops the token from landing in the terminal or in logs. The script was not restarted, since the SDK picks up the fresh token on its next request. Had the command warned that renewal failed, the next step would have been another `ant auth login`.

**Follow-up.** The team listed other ways to authenticate the script. `Anthropic::Client.new` takes an API key from the `ANTHROPIC_API_KEY` environment variable by default. A personal or service account key scoped to the organization must be accompanied by the workspace ID in the `anthropic-workspace-id` request header. Workload Identity Federation is a further option.